A freelance developer named Tomasz has been burned by general code reviews that mention a bit of everything and go deep on nothing. He wonders whether a tool could divide the work so that each concern gets real attention. PR Review Toolkit, a plugin in the Claude plugin marketplace, is organized that way: it has six agents, and every agent concentrates on a single aspect of code quality. The six aspects are comment accuracy, test coverage, error handling, type design, code guidelines and simplification opportunities. When Tomasz worries about one thing, such as whether his tests are sufficient, there is an agent whose whole focus is that concern. When he wants everything examined, the six together cover all six aspects.